Claude's natural language processing capabilities let it better interpret context and nuance in support tickets, including edge cases and ambiguous requests. The potential result is fewer misrouted or unclassified tickets that need manual intervention. Traditional machine learning systems often struggle with outliers and ambiguous inputs, and they frequently misclassify them or default to a catch-all category. Wanting better handling of such tickets is a reason to route with Claude.